Ines, a copywriter whose employer has a Claude Enterprise plan, finishes reading a reply in chat and notices a small card carrying her company's name and a question. She has a deadline. She wonders how long it will take and whether closing it just postpones it.

The card is a Claude survey, a short set of questions her organization's admins created to learn how people use Claude. It presents one question at a time and takes about 90 seconds in total. Each user sees a given survey once, and dismissing the card declines the survey. So closing it is a refusal, and if Ines wants her admins to hear her views, she should answer when the card appears.

Surveys are in beta for Enterprise plans and can't be used during the beta by organizations with customer-managed encryption keys (CMEK).